**When the summary forgets the appendix**

A graduate student built a literature-review agent on the Claude API and turned on compaction, the feature that replaces older conversation with a model-written summary once the context grows long. Afterward the agent still knew which organisms it had compared and the lifespan figures it had noted, but it could not recall one heterogeneity statistic from an appendix table.

This is the usual pattern for compaction. High-level facts central to the task, such as key figures the agent noted, identities and major comparisons, usually survive in the summary. Obscure specifics, such as a single table cell, usually do not. In an example run of a biology research agent, a summary of about 2,783 tokens kept 3 of 3 high-level facts and 0 of 3 obscure ones. The student can name the details that matter in the `instructions` parameter of the `compact_20260112` edit.